**Briefing: the Resolume Wire MCP Server in the Claude marketplace**

The Resolume Wire MCP Server is a plugin listed in the Claude marketplace on claude.com, at https://claude.com/marketplace/plugins/resolume-wire-mcp-server. Its tagline states the purpose in six words: "Control Resolume Wire using natural language." A user describes what they want in ordinary language, and an AI assistant carries out the control of Wire.

*Provenance.* The listing calls the plugin "the official Resolume MCP server." The word "official" is the listing's own description of the server.

*Role.* In this arrangement the MCP server is the component that lets an AI assistant operate Resolume Wire. According to the listing, that control happens in real time. The listing speaks of "AI assistants" in general and names no particular model.

*Intended use.* The work in question is on node-based patches, meaning Wire patches that are made up of nodes. The listing names two activities, building these patches and managing them, and says that both are done through natural language.

*Requirement.* The listing gives one condition, written as "Requires Resolume Wire 7.26+". Version 7.26 is the minimum, and later versions also meet the condition. An installation older than 7.26 falls outside what the listing states as required.

*Access.* The marketplace page carries an "Add to Claude" link, which opens in a new tab.